A global equities analyst wants to know how much of a manufacturer's sales come from Germany compared with the United States, and how each region is growing. The revenue-by-geography template in Task 2 (Financial Modeling) of the initiating-coverage skill is built for that view. The skill ships in the equity-research plugin of Anthropic's financial-services GitHub repository.

The template has four regions. North America lists the United States, Canada and Mexico. Europe lists the UK, Germany, France and Other Europe. Asia-Pacific and Rest of World are marked "[Similar structure]" and name no countries. Each region closes with three rows: a regional total (such as NA Total or Europe Total), % of Total, and YoY Growth %, the year-over-year change. A TOTAL REVENUE row ends the table, which should run 15-20 rows.